# Decision guide: choosing a monitoring signal for a Claude Code self-hosted environment

A Claude Code self-hosted environment (public beta on Team and Enterprise plans) has up to two kinds of process: the runner, which executes cloud sessions on your hosts, and the optional autoscaling orchestrator, which starts runners as sessions queue. Pick the signal by the question you need answered.

**Is the runner process alive?** Probe `GET /healthz` on the runner's configured health port. The endpoint comes up after the runner has registered and completed its startup checks, and it then answers `200 OK` for as long as the process lives. The status code ignores the state of the poll loop, so this probe finds a dead process and no other fault.

**Do you want time series to scrape?** Point Prometheus at `GET /metrics`. Every runner serves it on the port that also serves `/healthz`.

**Is the orchestrator ready?** Use its `GET /readyz` endpoint as the HTTP readiness probe. A `200` means the latest poll succeeded, and a `503` is returned otherwise. The endpoint needs Claude Code v2.1.341 or later.

**Do you want OpenTelemetry data in your own collector?** That export is enabled by `CLAUDE_CODE_ENABLE_TELEMETRY`. Despite its name, the variable has no effect on Anthropic's analytics, so it isn't the switch for the telemetry that sessions send to Anthropic.

**Do you want Datadog operational metrics?** Self-hosted environments leave them off by default. Opt in by setting `CLAUDE_CODE_BYOC_ENABLE_DATADOG=1` on the runner process; this is the single telemetry control specific to self-hosted environments.